Two weeks before a trade show, the only marketer at a small software company has a long list: a one-page sheet for the sales team, a proposal for a prospect, a downloadable guide, and posters and flyers for the booth. She wonders whether a single design tool connected to Claude can handle both the documents and the printed pieces. The Moda plugin for Claude covers both groups. It can create sales one-pagers, ebooks, reports, and proposal PDFs, and it can also create print-ready flyers, posters, and event collateral. Once she has connected Moda and added the company's brand, she can request each item from Claude in turn. One of the prompts Moda's listing suggests fits the sales sheet: "Create a one-page PDF from this brief."